When a user changes the settings of a Claude conversation, the Compliance API activity feed (`GET /v1/compliance/activities`) logs which conversation was affected. That conversation is identified by a tagged ID such as "claude_chat_01HX..." in `claude_chat_id`. A chat that belongs to a project can also be tied to it through `claude_project_id`, a field that may be missing or null. The activity type for this event is `claude_chat_settings_updated`, and this request lists only those records:

```
GET /v1/compliance/activities?activity_types[]=claude_chat_settings_updated
```